A developer of a recipe-planning app is filling in an internal table that records how each service in the stack treats data. His agent runs nutrition calculations in hosted containers that vanish from his view after each job, so he is about to write "nothing retained" in that row.

That entry would be wrong. The containers are cloud sandboxes from Claude Managed Agents, a beta feature, and Managed Agents is not eligible for zero data retention (ZDR). Sessions are stateful, and their transcripts stay until deleted.

A single exception exists: self-hosted Managed Agents under Legacy ZDR. Self-hosted means that the sandboxes run on the developer's own infrastructure, and the exception needs both parts, self-hosting and Legacy ZDR. His environment is `type: cloud`, so it falls outside the exception. The correct entry for the row is "not eligible for ZDR."